Volunteers at a birdwatching club test a Claude-based species identification helper with a script that one member wrote last spring. Each line of its results file labels the test case with a key called `case_id`. The member now building a report assumes the key must be renamed and opens an editor to write a find-and-replace step.

No renaming is needed with the hillclimb eval report tooling. Its built-in adapter, the component that reads a run directory and produces `state.json` for the report renderer, is forgiving about on-disk input. In `results.jsonl`, `adapter.load()` accepts the case id under any of three spellings:

- `prompt_id`
- `id`
- `case_id`

The club's key is on that list, so it can stay as it is. Had the script used some other name, such as `sighting_number`, renaming it to one of those three would be the fix.